**Worked example: building and extending a slide deck with Agent Skills in Go**

A developer wants `claude-opus-5-6` to create a presentation and then add a slide, using the Anthropic Go SDK and the non-beta `client.Messages.New`. Anthropic provides a `pptx` skill, described by an `anthropic.SkillParams` entry with a type, a skill id and a version. Skills load through the `OfContainers` variant of the `Container` union, and they need a code execution tool in `Tools`.

```go
skills := []anthropic.SkillParams{
    {Type: anthropic.SkillParamsTypeAnthropic, SkillID: "pptx", Version: anthropic.String("latest")},
}
tools := []anthropic.ToolUnionParam{
    {OfCodeExecutionTool20260521: &anthropic.CodeExecutionTool20260521Param{}},
}
first := anthropic.NewUserMessage(anthropic.NewTextBlock("Create a 3-slide presentation on tides"))

response, err := client.Messages.New(ctx, anthropic.MessageNewParams{
    Model:     "claude-opus-5-6",
    MaxTokens: 16000,
    Container: anthropic.MessageCreateParamsContainerUnion{
        OfContainers: &anthropic.ContainerParams{Skills: skills},
    },
    Tools:    tools,
    Messages: []anthropic.MessageParam{first},
})
if err != nil {
    log.Fatal(err)
}
```

The second request repeats three things: the skills, the tool and the conversation so far. `response.ToParam()` turns the reply into a history entry, placed before the new instruction.

```go
next := anthropic.MessageNewParams{
    Model:     "claude-opus-5-6",
    MaxTokens: 16000,
    Container: anthropic.MessageCreateParamsContainerUnion{
        OfContainers: &anthropic.ContainerParams{Skills: skills},
    },
    Tools: tools,
    Messages: []anthropic.MessageParam{
        first,
        response.ToParam(),
        anthropic.NewUserMessage(anthropic.NewTextBlock("Add a fourth slide")),
    },
}
if response.Container.ID != "" {
    next.Container.OfContainers.ID = anthropic.String(response.Container.ID)
}
```

Setting `ID` puts the follow-up on the same container. An empty `response.Container.ID` means the first response had no container, and in that case the id stays unset. To retrieve the deck, collect the `FileID` values from the code execution results and pass each to `client.Files.Download`.